**Turning a Claude Tag DM control back on**

Claude Tag's controls for stopping organization-billed DMs from Slack members without a Claude account (the restriction toggle, **Allow direct messages**, and the workspace's enable or respond switch) can be reversed. After you restore access, a member who hasn't reached a limit can use Claude in DMs again, and their daily briefs, the scheduled morning and end-of-day messages, resume. The member's 7-day limit keeps counting while access is off.